**Q: I thought the session-updated event covered settings changes on ordinary Claude chats too. Doesn't it?**

No, conversations have their own activity type. In the Compliance API feed (GET `/v1/compliance/activities`), `ccr_session_updated` is for the settings of a Claude Code session. When a user updates the settings for a conversation, the feed records `claude_chat_settings_updated`.

That event identifies the conversation in `claude_chat_id`, a tagged ID such as "claude_chat_01HX...". It also has an optional `claude_project_id`, which gives the project that the chat belongs to, if any. To list only these conversation settings changes, use:

```
GET /v1/compliance/activities?activity_types[]=claude_chat_settings_updated
```